An office manager at a small law firm is tidying up finished work and asks whether marking an engagement as done will remove its files, either now or after some period. With the privacy-legal plugin in Anthropic's claude-for-legal repository, it will not. The plugin's matter-workspace skill does not enforce retention, and it treats retention policy as out of its scope.

Closing a matter with `/privacy-legal:matter-workspace close <slug>` archives it rather than deleting it. The folder moves from `matters/<slug>/` to `matters/_archived/<slug>/`, where it is readable but not active. The skill notes that archiving is not deletion and that closed matters remain readable for retention and conflicts purposes. How long the firm keeps those files is a question that the office manager has to settle outside the skill.